# Decision Guide: Choosing a Source of Truth for SDLC Artifacts

A team adopting Anthropic's AI-native SDLC playbook (August 21, 2026) starts producing markdown artifacts such as `spec.md` and `plan.md`, yet it probably tracks the same things elsewhere already: work items in Jira, requirements in a tool with regulatory traceability, designs in Figma, approvals with a change board. The playbook says these systems are hard to displace, since auditors and regulators accept them and other teams rely on them, so the new process has to fit around them.

Its rule is to name one system as authoritative for every artifact, with all others holding a copy or a link. The answer may differ from one artifact to the next.

**Choose the repo if your organization is engineering-led.** The markdown files become the authoritative record, and the legacy system points to files within commits. The playbook says this can be one of the cleanest configurations, because every record sits in one tool with one timestamp authority.

**Choose the legacy system if the record stays there.** Jira, ServiceNow or the requirements tool remains authoritative and the markdown files are working copies. Claude reads the record when the session begins and, through an MCP connector, writes the outcome back in the same session that produced the spec or plan.

**Choose linkage if you are just starting the transition.** This is the minimum bar. Every artifact carries the record ID, and every legacy record carries the commit SHA of the markdown file. The playbook calls it a good place to start, with the caveat that two sources of truth then exist.

The legacy and markdown-first systems can coexist, according to the playbook, provided they are linked or one is declared authoritative.